The original code execution tool on the Claude Platform was Python-only. Its successor, v2, launched in beta on September 2, 2025 and widened what the tool could do. Anthropic listed Bash command execution and direct file manipulation as the new capabilities, and said that these included writing code in other languages. The v2 release replaced the earlier tool.